**Response shape after creating a scheduled deployment for a Claude agent? Want to log the useful fields.**

The Deployments API for Claude Managed Agents (beta) returns a deployment object with fields such as `id`, `status`, `paused_reason`, and `schedule`:

```json
{
  "id": "depl_01xyz",
  "status": "active",
  "paused_reason": null,
  "schedule": {
    "type": "cron",
    "expression": "0 20 * * 5",
    "timezone": "America/New_York",
    "last_run_at": null,
    "upcoming_runs_at": [
      "2026-05-09T00:00:00Z",
      "2026-05-16T00:00:00Z",
      "2026-05-23T00:00:00Z"
    ]
  }
}
```

Within `schedule`, you get `last_run_at` (null in this example) and `upcoming_runs_at`. The latter arrives populated with the next fire times, so logging it lets you confirm that the cron expression and timezone were set as you intended.